An IT administrator at a school district is building an internal helper with one open text box. Staff might ask it to look up a room booking, check a printer's status, combine several of those things, or do something he hasn't thought of. Each time he drafts a fixed sequence of steps, a colleague suggests a request that breaks it.

His situation calls for an agent built with Claude. Agents are the right choice when a developer is not sure exactly what task or task parameters Claude will be given. A workflow, which is a series of Claude calls in predetermined steps, depends on picturing the flow in advance, and he can't. With an agent he supplies a set of tools, such as his booking and printer lookups, passes each staff request as the goal, and expects Claude to figure out how to complete it with those tools.